# Worked example: predicting `reach` for five uploads

A Claude Enterprise team uses Create Plugin (`POST /v1/organizations/plugins`) in the Claude Plugins API, which uploads files as `multipart/form-data` to make an organization-owned Plugin and its first version, with optional `marketplace_id` and `release_notes`. The returned `reach` field says how far the served version reaches: `remote`, `privileged`, `contained`, or `null` when unclassified. Assume every file is readable and within size limits.

**1. An MCP server plus a hook.** The result is `remote`. Declaring an MCP server or a CLI, or something that counts as one, decides it.

**2. A hook that posts to a URL, nothing remote.** Hooks of every type make a version `privileged`. So do monitors, language servers, settings, and Claude Code workflows, which include any file in a root `workflows/` folder.

**3. A skill with this frontmatter and nothing else notable:**

```yaml
allowed-tools: TodoWrite
```

This one is `contained`. `allowed-tools` in a skill, command, or other Markdown file triggers `privileged` unless it is empty or names only `AskUserQuestion`, `TodoWrite`, and `ToolSearch`. Adding any other tool would change the result.

**4. A command whose text has a shell command marked with `!`.** It is `privileged`, because Claude Code can run that command when loading the text.

**5. A skill whose text becomes a `!` command only after an argument or plugin option is filled in.** The answer is again `privileged`. Text in other Markdown files can count too, such as any `SKILL.md`, or all Markdown files if the server cannot determine which ones Claude Code would load.